Live events and past events of a Claude Managed Agents (beta) session are fetched by different calls in Rust, and recovering from a dropped stream without loss takes both. For what happens from now on, a client opens `stream(&session.id)`, which sends nothing from before it was opened. For what has already happened, the client reads `list(&session.id).auto_pager()`. The two methods live on one resource of the SDK:

```rust
let events = client.beta().sessions().events();
```